`EnvVarMutating` and `console stderr` are two test collections in `anthropic-sdk-csharp`, Anthropic's official C# SDK repository.

```csharp
[Collection("EnvVarMutating")]
[Collection("console stderr")]
```

The first is joined by tests that mutate environment variables, and it is defined with parallelization disabled. The second is shared by tests that redirect `Console.Error`, so that they don't interleave with each other. Tests in either collection restore whatever they change.